Halfway through the billing period, a team lead at a newspaper gets a message from a reporter who fears she is close to her Claude spending cap. The lead wants a single view showing, for every member, the cap that actually applies and how much each person has spent so far.

List Effective Spend Limits, part of the Claude API's beta Organization API, returns that view:

```
GET /v1/organizations/spend_limits/effective
```

The response lists each member's effective spend limit, the one in force for that person, together with their period-to-date spend, the amount used since the current period began. Having both values per member lets the lead compare the reporter's spending with her limit directly, and check the rest of the newsroom in the same call.